**Making a Slurm submission return when the step finishes**

To learn when a GPU step has ended, a Claude Code session submits it with `sbatch --wait`, which returns only at that point. What it submits is a brief script kept in `jobs/`, with its log saved alongside. Environment activation comes on line one. The options cover the partition, `--gres=gpu:<n>`, `--cpus-per-task`, `--mem` and `--time`, plus any account or QoS settings demanded locally. Both the time format and the way `--gres` is spelled need checking against the site's expectations. Binder Gauntlet (anthropics/life-sciences) describes this pattern for Route B on Slurm.